Setting `effort` on an agent's model object, or in a session's model override, is how Managed Agents controls Claude's token spending. On Google Cloud that usage is not listed for Claude Models on Google Cloud (Google managed), whose effort support covers just the Messages API. The offering that does list it, for the same models as its own Messages API list, is Claude Models on Google Cloud (Anthropic managed).